Automatic model selection in Claude Enterprise does not start until an admin chooses it, either organization-wide or for custom roles. The team members covered by that choice see a new default in their model picker, but they are not locked in: any other model they have access to remains selectable. This opt-in feature is Anthropic's model router, which carries the name Auto.